**Q: Bedrock, computer use, Claude Haiku 5.5 today. Pointed it at Claude Sonnet 5.6 and got a 400. Tool is `computer_20251124`. Why?**

The tool version is the cause. On Amazon Bedrock, Claude Haiku 5.5 and Claude Sonnet 5.5 both accept `computer_20251124`, but Claude Sonnet 5.6 doesn't. It returns a 400 error for that tool and for every other computer use version that predates the `computer_toolset_20260801` toolset.

Switch your Bedrock code to `computer_toolset_20260801` and remove the beta header you sent for the old tool. Your request and agent loop need an update as well, since Claude Sonnet 5.6 can send several actions in a single turn with the toolset. If you send the `fine-grained-tool-streaming-2025-05-14` beta header, remove that too; it fails with the toolset.